A freelance developer has just cloned a sample app that triages errors on a schedule. Before running anything for his client, he wants to read where its pieces are described and learn which command brings them into existence.

He is looking at the claude-quickstarts version of the Sentry × Claude Managed Agents example, found at `managed-agents/sentry`. Claude Managed Agents is Anthropic's hosted runtime in which you define an agent and a sandboxed environment once and then run them in sessions. In this version, three resources are defined as YAML files: the vault, the environment and the agent. The files match this pattern:

```
agents/sentry-triage/*.yaml
```

Once he has read them, he creates the resources with the setup script and the `ant` CLI, a command-line tool:

```
./agents/setup.sh
```

This arrangement arrived when the example moved out of anthropics/claude-cookbooks.